The `typ` header states the token type of a Claude Tag identity token, the signed JWT Claude presents through Federated agent access, and its value depends on the recipient. A gateway, AWS, and Google Cloud receive `JWT`. An authorization server receives either `oauth-wag+jwt` or `JWT`, depending on the organization, so it should be configured to accept both values.